An errors sidecar, `errors.jsonl`, is where a Claude app eval can record harness failures, separate from `results.jsonl`. Such failures must stay out of the `(case, rep)` slot (test case plus repetition) in `results.jsonl`, since resume would then never run them again. The sidecar is append-only across resumes, with one entry per failed attempt. If the same `(case, rep)` later succeeds, its row in `results.jsonl` supersedes those error rows.